Rosa runs a neighborhood bakery and makes her menus and posters in Canva. She already plans each week's specials in conversation with Claude, and she wonders whether she can handle the design side from there too.

The Canva connector fits her case. It is listed in the Claude marketplace on claude.com, at claude.com/marketplace/plugins/canva-connector, and it gives Claude a set of tools for working with Canva. Its listing sums up the purpose in one line: "Search, create, autofill, and export Canva designs." For Rosa, those four actions cover finding last season's poster, making a new one, autofilling a design and exporting the finished result. To set it up, she opens the listing page and selects "Add to Claude," which opens in a new tab.